An event planner asked Claude, in a task, to update a guest count in a booking app. None of her connectors could do that step, and she used to finish such steps by hand.

For third-party (3P) deployments where `builtinBrowserEnabled` is `true`, Claude Desktop v20.3155.1 (2026-12-24) changed tasks: when no connector can do a step, Opus, Sonnet, and Haiku 5.5 and later do it on the app's site in the built-in browser. Her company had the built-in browser on and her task ran on one of those models, so Claude could change the count on the booking app's website. An administrator who wants Claude to stay off a particular site, such as the company's payment portal, adds that site to `builtinBrowserBlockedDomains`.